**Q: Our company runs Claude Code through the Claude apps gateway with a spend limit. Is there any way to see how many actual dollars I've used?**

Claude Code 2.1.284 added dollar amounts to the Claude apps gateway spend limit in two places: the `/usage` command and the status line. The display looks like "$271.40 / $500.00 spent this month". There is one condition: the gateway itself must run version 2.1.284 or later for the amounts to appear. In the same release, the status line's `rate_limits.spend_limit` data gained three fields, `used_usd`, `limit_usd` and `period`. If you see no dollar figures, check which version your gateway is running.